`/ship` is a Claude Code command with which developers who are not admins can start their own pull requests. It is run on a change the developer has made:

```
/ship
```

Claude reviews the change and works on feedback and failing checks to help get it ready to merge. What can merge depends on the developer's permissions and the repository's branch rules. When a team wants this under one policy, an admin can turn on Claude Ship, Anthropic's product for automating GitHub pull requests.